`ramp_limit_exceeded` is the value of `error.details.error_code` that the Claude Messages API returns when a 429 comes from a ramp limit, the cap on how fast token usage on a model can grow. The error type is `rate_limit_error` for both ramp limits and ordinary rate limits, so the error code is what separates them. This Python check works on a parsed error body:

```python
def is_ramp_limit(body):
    details = body["error"].get("details") or {}
    return details.get("error_code") == "ramp_limit_exceeded"
```